Outreach to tens of thousands of merchants is a highly manual job for DoorDash's sales teams. If AI could streamline it while making it more accurate, vetted and consistent, that would be "super powerful," said Andy Fang, DoorDash's CTO, speaking to Anthropic's Boris Cherny on Office Hours. Fang cited it as one of the uses beyond email triage on which the company was, at the time, only scratching the surface with Cowork.